# How to prepare an AKS cluster and managed identity for Claude API federation

These steps cover the Azure side of Entra Workload Identity, which lets an Azure Kubernetes Service (AKS) pod obtain a Microsoft Entra token and exchange it for an Anthropic access token.

**1. Turn on the OIDC issuer and workload identity.** This also installs the `azure-workload-identity` mutating webhook, the component that injects identity settings into pods. Manual webhook deployment is only for non-AKS clusters. Save the cluster's issuer URL for step 3.

```bash
az aks update --resource-group <RESOURCE_GROUP> --name <CLUSTER_NAME> \
  --enable-oidc-issuer --enable-workload-identity

AKS_OIDC_ISSUER=$(az aks show --resource-group <RESOURCE_GROUP> \
  --name <CLUSTER_NAME> --query oidcIssuerProfile.issuerUrl -o tsv)
```

**2. Create a user-assigned managed identity and record two values.** The Client ID is for the Kubernetes service account annotation and reaches the pod as `AZURE_CLIENT_ID`. The Object (principal) ID shows up in tokens as `oid`, the claim your Anthropic federation rule matches.

```bash
az identity create --resource-group <RESOURCE_GROUP> \
  --name claude-inference-identity --location <LOCATION>

IDENTITY_CLIENT_ID=$(az identity show --resource-group <RESOURCE_GROUP> \
  --name claude-inference-identity --query clientId -o tsv)

IDENTITY_OBJECT_ID=$(az identity show --resource-group <RESOURCE_GROUP> \
  --name claude-inference-identity --query principalId -o tsv)
```

**3. Add a federated credential to the identity.** It makes the identity trust the cluster's OIDC issuer for one named service account, here `claude-inference` in the `inference` namespace.

```bash
az identity federated-credential create \
  --resource-group <RESOURCE_GROUP> \
  --identity-name claude-inference-identity \
  --name claude-inference-aks \
  --issuer "$AKS_OIDC_ISSUER" \
  --subject system:serviceaccount:inference:claude-inference \
  --audience api://AzureADTokenExchange
```

Type the audience exactly as shown. `api://AzureADTokenExchange` is the fixed value that Entra expects on incoming Kubernetes service account tokens, and it has no connection to the app registration that represents the Claude API audience.

After these steps, create the annotated service account and run a labeled pod under it.